**Prompt order for caching on the Claude API**

*New to this. My prompt opens with the user's details and then has a long block of fixed instructions. Does the order matter for caching?*

Yes. Prompt caching on the Claude API reuses a prefix, the stretch of the prompt from its start that matches an earlier call. Put the static content first and whatever varies after it. In your case, the fixed instructions go at the front and the user's details follow, so that the long block can be read from the cache across requests.

Treat the move as a real prompt change, because the model now reads the material in a different order. Run your eval, the set of test tasks that you score quality on, with both orderings before shipping the new one.